`created_at` in a Safety Case file records when Anthropic sent the case, in UTC, and it starts the response clock. In Enterprise Frontier Safeguards (beta), a Safety Case asks your team to investigate a set of messages, and you have 7 calendar days from `created_at` to respond. If there is no valid response in that time, the case closes with a `status.reason.type` of `window_ended`.